**Server-side calls that run on the next request**

Not every server tool or MCP connector call completes inside the Claude Messages API response that contains it. Some are run by the API only when the following request arrives. To spot one, compare ids: look for a call whose `id` doesn't appear as `tool_use_id` in any later block of the same response. Before sending async tool results beside it, read `stop_reason`, since the right next request depends on that value. These calls appear as `server_tool_use` or `mcp_tool_use` blocks.